**I typed `/status` in my SSH session and got "On · not fully applied". What do these Sandbox values mean?**

In Claude Desktop 2.31226.0 or later, the **Sandbox** row of the **Session info** card shows one of five values when your policy includes the sandbox:

* **On · Strict**: Claude Code reports your policy's sandbox turned on and running.
* **Off · can't start**: `cannot_start` or `unsupported`.
* **Off**: `overridden`, and no sandbox is reported running.
* **On · not fully applied**: `overridden`, with a reported sandbox that Claude Desktop can't match to your policy.
* **Couldn't check**: `unknown`.

Yours is the fourth. The code values are the `reason` that your organization's collector receives for the check.